The stakeholder-summary skill in the commercial-legal plugin of Anthropic's claude-for-legal repository enforces a four-part structure for contract summaries, under 200 words in total. First comes one paragraph giving the verdict and what the agreement is, in business terms and plain English. A second paragraph covers the catch, meaning the thing that would surprise the stakeholder later if nobody told them now. Then follow a checklist of 2-3 items the stakeholder actually needs to do and a one-line close with approval timing.